For Messages API code written against Claude Sonnet 5, the upgrade to Claude Sonnet 5.6 is neutral on input and output prices, which are the same. The breaking points lie in the request. Thinking can't be disabled. Forced tool use, meaning a tool choice of `any` or `tool`, returns an error, while `auto` and `none` remain valid. Edits to earlier turns return errors as well. A request that omits effort, the control over how much the model thinks, now gets `medium` instead of the `high` default of Claude Sonnet 5.